It is the last day of the quarter, and an account executive has two deals waiting. One agreement still needs internal sign-off. The other is final and only has to reach the customer to be signed. She has been working in Claude all afternoon and asks whether it can move these along or can only read them.

According to its Claude marketplace listing, the SpotDraft plugin does more than retrieve information. The listing says that with Claude connected to SpotDraft, a user can "kick off approvals or send contracts out for signature." The first action fits the deal awaiting sign-off, and the plugin's tool list includes `create_contract_approvals`. The second fits the finished agreement. With her SpotDraft workspace connected, she asks Claude to start approvals on the first contract and to send the second out for signature.